**Narrow tools and code execution as input reducers**

Narrow tools and code execution both limit how much data enters Claude's context on the Claude API. A narrow tool returns just the page or the fields that a task needs, leaving the rest of a long document outside. Code execution serves tabular data: Claude queries a file inside a sandbox. These approaches can introduce an extra call or extra tokens in other places, which is why an eval should settle whether to adopt them.